Halfway through a setup checklist meant for Claude Platform, a developer of a screenplay-feedback tool stops. The tool runs on Claude Models on Google Cloud (Google managed), and the goal is to let a film studio decide who holds its safety data.

That goal calls for Enterprise Frontier Safeguards (EFS), under which eligible customers use supported models and their safety data stays in a bucket held by the vendor or the customer. The Google managed platform has setup steps of its own, the Google Cloud setup steps for platforms, and the developer follows those instead of the other EFS setup steps.

On this platform, EFS for customer traffic is a beta on the Messages API. It names three models, all in the Fable family: Claude Fable 5.2, Claude Fable 5.1 and Claude Fable 5. Anthropic must approve a company before it can offer EFS.